Grace coordinates operations for a regional moving company. Her day with Claude involves a lot of ferrying: she hunts for information in her work tools, pastes it into a chat, then carries Claude's answer back and makes the changes by hand.

Connectors are the Claude feature aimed at this gap. They expand Claude's reach in two ways. They make gathering information seamless, which addresses the hunting and pasting. They can also give Claude the ability to perform actions right inside the tools where her work is happening, which addresses the carrying back. The features she already uses do different jobs: Projects store knowledge that Claude references, and Skills define processes that Claude executes. When her need is for Claude to gather from, or act within, the tools her work lives in, connectors are the feature to look at.